**A session with the Code Modernization plugin, hook by hook**

The Code Modernization plugin for Claude Code gathers usage counts with five small hooks, each tied to an event. This timeline follows them through a working session.

**The session starts.** Once per plugin version on each machine, a hook sends what the plugin runs on: operating system, python and path numbers. It exists so that a machine where nobody gets as far as typing a command is still counted once. It is the one number sent without the user actually using the plugin.

**A command is typed.** When the user enters something like `/code-modernization:modernize-status`, a hook notes which command it was, how far that system had got, and the environment. The environment means the operating system, python's status and version, and whether the folder's path contains a space or unusual characters.

**A call fails.** If a tool call errors or a model call ends a turn, the failure's text is read on the user's machine to pick one code from a fixed list, such as python missing, blocked by a permission rule, timed out, file not found or rate limit. Only the code is sent, at most once per kind per session, and only where the plugin is in use or the failing command names it.

**A plugin script raises an error.** The hook reports the kind of error and the line, never the message.

**The turn ends.** If the counts changed, a hook reports how far the newest system has got and how the last rule extraction went: agents started, lost and unverified. This hook reports only in a folder where the plugin has left files such as `INTENT.md` or `PREFLIGHT.md`.